**Q: Probe SDK for certifying managed devices. How?**

The probe-sdk skill in the partner-built Zoom plugin for Claude, part of Anthropic's knowledge-work-plugins repository, describes this as its "Managed Device Certification" scenario. It has three steps. First, run automated Zoom Probe SDK diagnostic checks across your approved browser/device matrix, meaning the browsers and devices you have approved. Second, persist the results, keeping both the pass/fail score and the feature support profile. Third, use that certification output to guide endpoint policy and rollout.